The `k12-lesson-plan-creation` skill in Anthropic's `anthropics/k12-teacher-skills` repository closes its typical grades 3–5 English language arts arc with a Writing Task and an Exit Ticket. The Writing Task is text-dependent, with a prompt such as "Using evidence from paragraphs ___ and ___, explain how the author shows…". Students in grades 3–4 write opinion, and students in grade 5 write argument with evidence. The Exit Ticket consists of one text-dependent question that requires inference or craft analysis.